A new hire opens a buyout model and wants to tell quickly which numbers were typed in and which come from elsewhere. The lbo-model skill in Anthropic's anthropics/financial-services repository has Claude mark this through font color in LBO (Leveraged Buyout) workbooks, with four categories:

- Blue (0000FF) is for hardcoded inputs, meaning typed numbers that don't reference other cells.
- Black (000000) is for formulas that use operators or functions, such as `=B4*B5`, `=SUM()` or `=-MAX(0,B4)`.
- Purple (800080) is for direct links to cells on the same tab with no calculation, such as `=B9`.
- Green (008000) is for links to cells on different tabs, such as `=Assumptions!B5` or `='Operating Model'!C10`.

Inside Excel's Office JS environment, the font color is set with `range.format.font.color`.